Kenji writes the browser side of a newsroom's interview tool. A backend colleague set up the transcription server, and Kenji needs to know what will come back to his page, especially when something goes wrong at Zoom's end.

The server follows the Fast Mode Node Example from the Zoom plugin's scribe skill, a proxy in front of Zoom Scribe. It reads Zoom Scribe's response as text and relays it to the caller with Zoom's own HTTP status code and the `application/json` content type. The code does not parse or reshape the body, and the same two lines run after both the file-upload call and the URL call. Here `response` is the result of the `fetch` call to Zoom:

```js
const text = await response.text();
res.status(response.status).type('application/json').send(text);
```

When Zoom answers, the status and body that Kenji's page receives are the ones Zoom sent, so he can check the status code before using the body.